**Incident review (illustrative): a Claude eval pilot that appeared to be free**

*What happened.* A team wanted to know the cost of evaluating its Claude-powered meeting-notes feature. It correctly declined to guess token counts, which are routinely wrong by 3-10×, and also set aside its historical logs. The plan was the sound one: run a measured pilot (a small trial), read `usage`, and multiply. The pilot finished, and every row showed a `cost_usd` of `$0.00` with an empty `usage`. Multiplied out, the estimate was zero, and it nearly went into the summary.

*Cause.* The eval runner, the script that sends each input through the app, looked up usage under a mismatched field name. A default value filled the gap, so each row was written without complaint.

*What should have flagged it.* Before any number is reported, each metric on each row has to be present and plausible. Four patterns are almost never genuine measurements:

- `cost_usd` equal to `$0.00`
- `latency_s` equal to `0.0`
- an empty `usage`
- a metric holding one constant value across all cases

A zero in a column that can never legitimately be zero is a defect in the runner. The usual origins are a field-name mismatch, a lookup that failed silently, or a default that concealed an exception.

*Corrective actions.* The runner now fails loud: when a case succeeds but a required field is absent, it raises an error and writes no row. Whoever presents results stops on seeing such a zero and does not show the number. The team repeated the pilot and based its estimate on the measured `usage` from that run.